**Three directions that old usage can travel**

Into a project for the first time, into a different project, or into the rows with no project: these are the possible moves for usage that occurred before December 15, 2026 (UTC) without a project assigned. Usage that did have a project when it occurred isn't moved. For anyone comparing reports by project from Claude Platform's beta Usage and Cost Analytics API (header `analytics-usage-cost-2026-08-24`), the trigger for such a move is a new calculation of a past month's split by project.